**I rewound too far in Claude Code and lost the last few messages plus the file edits. I always assumed a rewind was one-way. Am I stuck?**

Not if you act right away and your version is recent enough. Claude Code 2.1.361, released January 6, 2027, added an undo to the `/rewind` menu. Open `/rewind` again right after the rewind, and the undo can bring back both the messages and the files that you rewound. Timing is the condition to remember: the undo was introduced for use right after a rewind, so reach for it before you carry on with the conversation. To confirm that your installation has it, run `claude --version` and check the number against 2.1.361.